**With server-side fallback on, how do I detect that the backup model answered?**

Search `usage.iterations` in the beta Messages API (`POST /v1/messages`) response for an entry with `type: "fallback_message"`. Its presence is the signal that a fallback model served the response, and the entry includes a `model` field.

It is the terminal entry of a fallback-served turn: when a fallback hop's output becomes the returned message, the iteration that completed it is typed `fallback_message` where it would otherwise be `message`. Seeing `message` entries in the same list is normal. A hop that declined produces `message` entries, and so do the earlier tool-loop iterations of the hop that ended up serving the answer.